**Q: Are server-managed restrictions guaranteed from the first second a new hire uses Claude Code?**

No. On a first launch with no cached server-managed settings, when the developer signs in at startup (a first run, or after `/logout`), Claude Code waits up to five seconds for the fetch and then opens the session. The developer might start working while the fetch continues, before the settings load and the restrictions take effect. Settings that need security approval apply once the developer approves them.

Two situations override this. On a saved Team or Enterprise claude.ai login, Anthropic usually requires the organization's settings before a session starts. A client signed in through a Claude apps gateway waits for the gateway's settings instead.